**Design note: one shared Anthropic Ruby client for a multithreaded service**

A Ruby service that calls the Claude API from many threads has to decide how many `Anthropic::Client` objects to build. In most settings the recommended number is one per application, and three properties of the Anthropic Ruby SDK bear on that choice.

First, client instances are threadsafe, so worker threads can share a single object. Second, every instance owns a separate HTTP connection pool, which is the set of connections its requests draw from, and that pool holds 99 connections by default. Building a client for each job would create a new pool each time. Third, a pool that runs dry makes callers wait: once every connection is checked out, the next request queues until one comes free, and the time spent in that queue is charged against the request timeout.

```ruby
ANTHROPIC = Anthropic::Client.new

threads = 4.times.map do
  Thread.new do
    ANTHROPIC.messages.create(
      max_tokens: 1024,
      messages: [{role: "user", content: "Hello, Claude"}],
      model: Anthropic::Model::CLAUDE_OPUS_5_6
    )
  end
end
threads.each(&:join)
```

Two limits go into the design. Forking is more restricted than threading, because a client is fork-safe only at moments when it has no HTTP request in flight. A process that forks should therefore do so while the client is idle. The thread-safety statement also covers the client alone. Other classes in the SDK have no locks around their underlying data structures unless otherwise specified, so code that shares such objects between threads cannot count on the SDK for synchronization.